**Q: I asked Claude Code to run `lsof` on my Mac to see what another program had open, and the output looked thin. Could the sandbox be hiding some of it?**

Yes, that could be the cause. Claude Code 2.1.323 changed the Bash sandbox on macOS so that `lsof` and similar tools may show less about processes that a command did not start. Another program already running on your machine fits that description, since the sandboxed command didn't start it. The changelog's wording is "may show less," and it lists the change for macOS. Sparse output from inside the sandbox therefore isn't proof that the other process has little open.